**Q: A friend told me that once Model Improvement is on, every Claude chat counts, even the Incognito ones. True?**

Your friend has that wrong. Incognito chats in Claude are not used to improve Claude, and that holds even when you have enabled Model Improvement in your Privacy Settings. Model Improvement is the setting through which users of the consumer plans (Claude Free, Pro and Max) allow Anthropic to use their chats and coding sessions to improve Claude. You can therefore leave the setting on for ordinary conversations and start an Incognito chat when you don't want a particular conversation used to improve Claude.